**`ANTHROPIC_API_KEY` is set, but Claude Code ignores it silently**

You exported a key, perhaps one issued by your organization's LLM gateway, as `ANTHROPIC_API_KEY`, yet an interactive Claude Code session neither uses it nor shows a prompt about it. In interactive mode the key has to be approved once, and Claude Code remembers a refusal: a key you previously declined is skipped without a second question. To reverse that decision, run `/config` and switch on the option named `Use custom API key`.